**How Chat restrictions are enforced (Claude Desktop on 3P)**

Chat's restrictions in Claude Desktop on third-party (3P), such as limited filesystem access and no code execution on the host, are enforced by the app on Claude itself and not only in the user interface. There is an exception for plugins. Some of the restrictions don't apply to a plugin that the conversation loads, since its hooks and mods run on the device as the user.